While tidying a list of permitted models, an engineering operations lead at a logistics firm worries that he has removed too much. He would like to learn about a mistake when the service starts rather than from confused developers.

Claude Code 2.1.284 added startup warnings to the Claude apps gateway for two problems in a managed policy, the admin-set configuration for Claude Code. Both concern `availableModels`, the list of allowed models.

The first warning appears when `availableModels` is empty. The second appears when `availableModels` leaves out the model that Claude Code starts on and the policy sets neither `model` nor `enforceAvailableModels`. He reads the gateway's warnings at startup. If the second one shows, he checks whether the starting model belongs in the list or whether one of those two settings is missing.